**Is compressing images before sending them to Claude a free speedup?**

*I assumed I could crank up JPEG compression on everything, since smaller requests are faster and the model won't notice.*

Half of that is right. Using a lossy format such as JPEG, or WebP in lossy mode, shrinks the request you send to the Claude API, and that can reduce latency. The model can be affected, however. Lossy compression can introduce artifacts that hurt Claude's performance, and the risk is greater when an image goes through several compression passes. Heavy JPEG compression, for instance, can make text hard to read. To confirm that your settings suit the task, open and inspect the actual images your application sends to the API, rather than the originals.